An operations engineer runs a large CRM export at night. She has two worries: how much of the company's call allowance the scripts have used, and how to fetch the next chunk when the download arrives in pieces.

Two Salesforce REST API headers answer these, as described in the salesforce-api skill reference of the salesforce plugin in anthropics/claude-tag-plugins. The first reports the rolling 24-hour API call budget in this form:

```
Sforce-Limit-Info: api-usage=<used>/<max>
```

Comparing `<used>` with `<max>` shows how much room is left. The window rolls over 24 hours.

The second header, `Sforce-Locator`, is the continuation token for bulk query results. It paginates the CSV download of a Bulk API 2.0 query job, whose results endpoint accepts the parameters `locator` and `maxRecords`:

```
GET /services/data/v66.0/jobs/query/{jobId}/results?locator=<token>
```